**Q: Weird one. I added an MCP server to Claude Code yesterday, opened a different repo today, and it's gone. Aren't servers global once you add them?**

They aren't global by default. If the confirmation from `claude mcp add` ended in `to local config`, the Model Context Protocol (MCP) server was registered to you for that one project. Start Claude Code in another project and the server isn't active there.

To register a server once and have it in all your projects, add it at user scope by passing `--scope user`:

```bash
claude mcp add --scope user --transport http claude-code-docs https://code.claude.com/docs/mcp
```

That example uses the hosted Claude Code documentation server. A user-scoped server is available only to you, across every project.